**Team style guide: import conventions for Claude API Java SDK code**

These rules apply to every file in the repository that uses the Claude API Java SDK.

**Rule 1. Read the call before writing the imports.** A file that calls `client.messages()` takes its message types from `com.anthropic.models.messages`. A file that calls `client.beta().messages()` takes them from `com.anthropic.models.beta.messages`.

**Rule 2. Always import `MessageCreateParams` by its full name.** Each of those two packages defines a class called `MessageCreateParams`. The beta package marks many of its types with a prefix, as in `BetaMessage`, `BetaStopReason` and the `BetaTool*` family, yet its request type has no such marker. An explicit import line is how a reviewer sees which of the two a file uses.

**Rule 3. Keep a non-beta request in one package.** The request type, the `Model` type, the response type and the stop reason all share a prefix:

```java
import com.anthropic.models.messages.Message;
import com.anthropic.models.messages.MessageCreateParams;
import com.anthropic.models.messages.Model;
import com.anthropic.models.messages.StopReason;
```

**Rule 4. Put client imports in their own group.** `AnthropicClient` and `AnthropicOkHttpClient` are not request or response types, and they are not under `com.anthropic.models`. Their prefixes are `com.anthropic.client` / `com.anthropic.client.okhttp`.

**Rule 5. Prefer one path per file.** Java cannot import two classes with the same simple name into one file. When a file must use both paths, import one request type and write the other out in full where it is used, for example `com.anthropic.models.beta.messages.MessageCreateParams`.